**Environments in Claude Managed Agents nest their settings under `config`. Should I wrap the agent's model and tools the same way?**

No wrapper is used there. Under the `managed-agents-2026-04-01` beta, `model`, `system` (the system prompt) and `tools` are top-level fields of the `POST /v1/agents` body, sitting directly beside `name`:

```json
{
  "name": "Code Reviewer",
  "model": "claude-opus-5-6",
  "system": "You are a senior code reviewer. Be thorough and constructive.",
  "tools": [
    {
      "type": "agent_toolset_20260401",
      "default_config": { "permission_policy": { "type": "auto" } },
      "configs": [
        { "name": "web_fetch", "enabled": false },
        { "name": "web_search", "enabled": false }
      ]
    }
  ]
}
```

The `config` object that you remember belongs to `POST /v1/environments`. With the `auto` permission policy shown here, a tool call can pause for your approval. Answer `deny` when nobody is watching the run, and never answer `allow` to every paused call.